# Decision Guide: Matching a Claude Model's Cutoff to the Period You Are Asking About

When a question depends on recent events, compare the date of those events with the model's knowledge cutoff, the date up to which its training data runs. A Claude model may not know about anything later than its cutoff, and its answers on such topics may be inaccurate. The cases below compare several models on that one criterion.

**Your topic runs into July through September 2026.** Claude Opus 5.6 and Claude Sonnet 5.6 were trained on data up until October 2026, so these months come before their cutoff.

**Your topic ends in spring 2026.** Claude Fable 5.2 and Claude Fable 5.1 both have training data reaching June 2026. The two versions are equal here, so moving from Claude Fable 5.1 to Claude Fable 5.2 does not bring a later cutoff. Claude Opus 5 stops one month sooner, with data up until May 2026.

**Your topic ends in mid-2025 or earlier.** Claude Sonnet 4.6 and Claude Opus 4.6 were trained on data up until August 2025, so the period before that month precedes their cutoff. For a question about late 2025 or about 2026, either of these two models may lack accurate information.

**Your topic is later than October 2026.** It falls after the cutoff of every model named above, including Claude Opus 5.6 and Claude Sonnet 5.6. Any of them may be unaware of the event, so treat the answer as possibly inaccurate.